Engineers at a robotics lab run day-long control-code reviews with Claude Mythos 5 and count on older turns being summarized automatically. They are comparing clouds for the review tool.

Threshold compaction (beta, Messages API, `compact_20260112` edit with the `compact-2026-01-12` header) provides the summaries, and its Mythos coverage differs from cloud to cloud:

| Platform | Mythos models listed |
| --- | --- |
| Amazon Bedrock | Claude Mythos 5.1, Claude Mythos 5 |
| Amazon Bedrock (bedrock-runtime) | Claude Mythos 5.2, Claude Mythos 5.1 |
| Claude Models on Google Cloud (Anthropic managed) | Claude Mythos 5.2, 5.1 and 5 |
| Claude Platform on AWS | None |

Among these four, Claude Mythos 5 fits Amazon Bedrock or Google Cloud (Anthropic managed). Moving to bedrock-runtime would mean changing to Claude Mythos 5.1 or 5.2. Claude Mythos 5.1 is the one version listed on both Bedrock options, and Claude Platform on AWS has no Mythos model for compaction.